**Create Bundle (Claude Tag API, beta)**

```
POST /v1/organizations/claude_tag/bundles
```

Create Bundle adds a new Bundle to the organization. A Bundle is the Claude Tag object that can grant Plugins, GitHub repositories, credentials and domains, but a freshly created one grants nothing and is attached to nothing. If the organization already has 400 or more Bundles, the request returns HTTP 400.